A climbing gym's route-description generator keeps installing a 0.x release of the `anthropic` Python SDK, because its dependency line was written for that series. To reach 1.x the requirement has to be rewritten, and the developer notices that the gym's three small services each express versions differently.

Each file keeps its existing style. A file that uses ranges gets:

```
anthropic>=1,<2
```

A file written in compatible-release style gets the line below, and a Poetry project uses `^1.0` for the same intent:

```
anthropic~=1.0
```

A file that pins exactly gets `anthropic==<latest 1.x>`, with the placeholder replaced by a real published version. Running `pip index versions anthropic` lists the releases, and the newest 1.x is the one to use. The new requirement also presumes Python 3.10 or later, which 1.x needs.